A freelance web designer named Oskar juggles several client folders. After lunch he usually wants the conversation he was just having with Claude Code, but some days he needs one from earlier in the week, and he kept mixing up which command did what.

The Claude Code CLI has one command for each case:

```bash
claude --continue   # reopens the most recent session in the current directory
claude --resume     # opens the session picker
```

A session is a saved conversation tied to a project directory. Because `claude --continue` looks at the current directory, Oskar changes into the right client's folder before running it. When the latest conversation is not the one he wants, he runs `claude --resume` with no argument and chooses from the session picker.